`VAR=""` does not remove a credential environment variable as far as the Anthropic SDK is concerned. The variable stays exported, and an empty value can win its precedence slot, so authentication fails with an empty credential. This matters when clearing an API key so that Workload Identity Federation takes over. Delete the variable instead of blanking it:

```bash
unset ANTHROPIC_API_KEY
```